Lucas, a freelance advertising consultant, has a new client: a regional gym chain that wants more sign-ups. Before any ad runs in Google Display & Video 360 (DV360), he must decide how to structure the buying, whom to reach, where to appear and how to count results.

For that stage, the Claude marketplace plugin Display & Video 360 Skills - Automations.app includes `dv360-campaign-planning`, one of its 12 AI agent skills for DV360. The plugin's listing says that the skill plans three things in DV360: campaigns, insertion orders and line items. It plans them by four criteria: objective, inventory, audience and conversion measurement. These line up with Lucas's decisions, since sign-ups are the objective, placement is a matter of inventory, the people to reach are the audience, and counting results is conversion measurement.

He adds the plugin with the listing's "Add to Claude" link.